**Changing a conversation's setup without losing cached tokens**

Suppose a long conversation on the Claude API already has its tool definitions and system prompt cached, and the application now needs different instructions or tools. Rewriting either one would alter the cached prefix, the opening part of the prompt that must be identical for a cache hit. The way around this is to resend `tools` and the top-level system prompt untouched and add the change at the end of the conversation. The mechanism, available on supported models only, is the mid-conversation system message, written as `{"role": "system"}`.